Better performance in coding and professional work, compared with Claude Opus 5.5 and Claude Sonnet 5.5, was the central claim of an Anthropic changelog entry announcing two newly available models. Anthropic called the pair smarter models for those kinds of work. The two releases it was describing were Claude Opus 5.6 and Claude Sonnet 5.6, announced together in a single entry.